Tool stubbing in a Claude app eval replaces the app's real tools with stand-ins, which can optionally replay canned tool results. It is reserved for flows that cannot run safely or reproducibly. That covers two cases: tools with real-world side effects, such as sending emails, writing to databases or deleting files, and tools that depend on live external state that has since changed. With stubs in place, the grader scores the model's tool calls and response text instead of the downstream effect.